Lena administers systems for a city planning department and is working through her pre-launch tests for the desktop app. All her trial requests succeed, so she has never seen what the proxy does when the model provider says no.

She needs to provoke a rejection on purpose. An LLM gateway for Claude Desktop on 3P (third-party) must forward the provider's status code and error body unchanged, and the check is to send an oversized request through the gateway. Lena then confirms that the client receives the provider's status code and the provider's error body. If either has been replaced with the gateway's own, she corrects the gateway before rollout. The test is worth running because, where the provider's too-long error is the compaction trigger, a session compacts the conversation and retries only if that error arrives unchanged.